Ngozi's reference material is scattered. A design-system export sits in her downloads, screenshots are on her desktop, and the sitemap is somewhere else again. She wants Claude to check her product for existing versions of a filter, and she doesn't want to copy the result out by hand.

A working folder in Claude Cowork solves this for a pattern consistency audit, the check in which Claude finds surfaces that already solve a design problem. She drags the files she'll use into one folder: a Figma export of the design system, screenshots of the surfaces she already knows about, and the product sitemap. Then she points Claude at that folder in Cowork's chat bar, for example `Design-system / Audits / inline-filter`. Claude reads from the folder and writes the finished audit back to it.